**Left-out response (async tools, Claude API)**

A left-out response is a Claude response that the application doesn't add to `messages`, for example because it was empty or because `max_tokens` cut it off partway through a tool call. The `user` message sent last then remains the end of the conversation, so the next async tool result belongs inside it. A message may hold just one result for each call. When it holds nothing yet for the call in question, the new result is simply added, whether it is running or final.